Last year a sales operations manager rolled out a new quoting process, and within a few months half the team had drifted back to the old spreadsheet. This time he wants the proposal to cover both launch and aftermath.

The change-request skill in Anthropic's Operations plugin has Claude apply four stages: assess, plan, execute and sustain. The last two address his problem.

**Execute** means announcing the change and explaining the "why", training and supporting people, monitoring adoption and addressing resistance.

**Sustain** means measuring adoption and effectiveness, reinforcing new behaviors, addressing lingering issues and documenting lessons learned.

Adoption appears in both stages: it is monitored during Execute and measured during Sustain. The drift he saw falls under reinforcing new behaviors. He invokes the skill with `/change-request` and a description of the revised process.